Within the hour was how quickly Tennr's recruiters got production changes back after filing natural-language requests for the company's offer portal, Anthropic reported in September 2026. The Slack agent doing the work had been taught the team's ops conventions in-channel: an emoji status legend, plus a ticket format covering numbered tickets, requester, commit link, screenshots and a live test link. Tennr's VP of Business Operations and Strategy, Abe Griffiths, named the beta product and its role: "Claude Tag is what makes internal tooling viable at all."